Moving a Ruby application from one provider of Claude models to another can change how refusal fallback, the beta retry of a refused request on a different model, has to be set up. The question to settle first is whether the new provider supports it on the server. If it does, the Claude Fable 5.2 request includes these arguments on the beta messages call:

```ruby
fallbacks: [{model: "claude-opus-4-8"}],
betas: ["server-side-fallback-2026-07-01"]
```

If it does not, remove `fallbacks` and let the Anthropic Ruby SDK perform the retry itself, by creating the client with `Anthropic::BetaRefusalFallbackMiddleware` and passing a per-conversation `Anthropic::BetaFallbackState` on each beta call.